**Q: I want my Claude Code plugin to run something on its own when certain things happen in a session. Where do I set that up?**

You want hooks. In a Claude Code plugin, a hook is an event handler written as JSON configuration. According to the plugin-structure skill in Anthropic's plugin-dev plugin, the configuration can live in either of two places: a dedicated file at `hooks/hooks.json`, or inline in the plugin's manifest, `plugin.json`. There is no separate registration step, because hooks register automatically when the plugin is enabled. After that, nobody has to invoke them by hand either. They execute automatically in response to Claude Code events, such as PreToolUse or SessionStart.